**I'm enabling streaming for a Vertex-format gateway on self-hosted Claude Managed Agents. Should I change my URL to end in `:streamRawPredict`?**

Leave `:rawPredict` in `inference.gateway.url`. When `inference.provider` is `gateway` and `inference.gateway.streaming` is `true`, the server derives the streamed address from the URL you configured. With `vertex-raw-predict`, the call goes to the same URL with `:streamRawPredict` in place of `:rawPredict`.

```yaml
inference:
  gateway:
    format: vertex-raw-predict
    url: "https://gateway.example.com/models/{model}:rawPredict"
    streaming: true
```

The host and path here are placeholders. The `bedrock-invoke` format follows a different rule: its streamed call goes to the configured URL with `-with-response-stream` appended. Both formats default to streaming off, so these addresses are used only after you enable it.